**Q: I've edited for years, and my worry with AI revision is that it quietly shifts what a sentence means. My understanding is that the revision skill in Content Writer Skills - Automations.app rewrites freely, approved legal wording included. True?**

That is mistaken. The content-editorial-revision skill, part of this plugin in the Claude marketplace, is described in its listing as revising existing drafts "without silently changing factual meaning, author intent or approved legal wording." What it does work on is the argument, structure, clarity, tone and precision of a draft. The listing's limit is specifically on silent changes to those three protected things: the facts' meaning, the author's intent, and legal wording that has been approved.